**Tracing where each piece of async Java code executes**

To work out which thread runs your code in an async Anthropic Java SDK call, look at how and when you attached it. Stream handlers go to the `streamHandlerExecutor`. A callback added once the future is already done executes on whichever thread added it. Anything attached through an `Async`-suffixed method such as `thenApplyAsync` stays off the client's completion executor. A callback chained earlier with a method like `thenApply` runs on that completion executor, the per-client executor that also launches async Claude API requests and handles their responses.